**Stytch MCP Server: Redirect URL tools**

The Stytch MCP Server, which comes with the Stytch plugin in the Claude marketplace and lets AI assistants programmatically manage a Stytch Project, has four tools for Redirect URLs:

```
createRedirectURL
getAllRedirectURLs
updateRedirectURL
deleteRedirectURL
```

In order, they create a Redirect URL, retrieve all of them, update one and delete one. Redirect URLs are among the items that the plugin's marketplace description mentions by name.